# Troubleshooting: no "Set up programmatic access" toggle when creating an MCP tunnel

**Applies to:** MCP tunnels on Claude Platform (research preview, available by access request). A tunnel carries traffic to MCP servers in your private network through a tunnel stack that you run there.

**Symptom.** The **Create tunnel** dialog in the Claude Console shows a notice where you expected the **Set up programmatic access** toggle.

**Cause.** The toggle is shown only to people whose role can manage federation rules. Federation rules belong to Workload Identity Federation, which programmatic access relies on. Without that permission the Console puts a notice in the toggle's place, and your stack uses the manual flow. Nothing else about creating the tunnel changes.

**Not the same problem.** If you can open the **MCP tunnels** page and read tunnel details but can't change anything, check your organization role. The developer role is view-only for tunnels. Creating or archiving a tunnel, rotating its token and managing its certificates all take the admin role.

**Fix 1: continue manually.** This path is fully supported, and the Helm and Docker Compose deploy guides each have a **Without programmatic access** tab.

1. Finish creating the tunnel.
2. On its detail page, click the eye icon beside **Token** to reveal the tunnel token. Handle it as a secret.
3. Generate a CA certificate and register it on the tunnel.
4. Give the token and your server certificate to the tunnel stack as secrets.

**Fix 2: create the tunnel with the right permission.** For someone who can manage federation rules, the toggle is present but off by default. Switching it on exposes a **Federation rule** picker, which takes an existing rule with the `workspace:manage_tunnels` scope or builds a new one through **Create federation rule**.